Claude Sonnet 4.6 chats on the Free, Pro, Max, and Ultra plans move to Claude Sonnet 5.5 or the user's default model as they are continued, as of December 8, 2026. The switch is not universal: some chats, tasks, and scheduled tasks don't change automatically. For that reason Anthropic recommends choosing Sonnet 5.5 in each one. A different model can be picked at any time.